**How do I tell which storage folder Office is using for Claude for M365 right now? Windows.**

Check the command line of the running WebView2 process. Open only the affected Office app and the Claude pane, send a test message, and keep the pane open while you run this in PowerShell:

```powershell
Get-CimInstance Win32_Process -Filter "Name='msedgewebview2.exe'" |
  Select-Object -ExpandProperty CommandLine |
  Select-String -SimpleMatch 'Wef\webview2'
```

In the output, the `--user-data-dir` value is the folder in use. The add-in's store sits in the `Default\IndexedDB` folder inside it. There you'll find either `https_pivot.claude.ai_0.indexeddb.leveldb`, with attachments in the matching `https_pivot.claude.ai_0.indexeddb.blob` folder (the older format), or a folder named exactly `https_pivot.claude.ai_0` (the newer format).